**A terabyte of daily logs with Claude in front of them**

Roughly one terabyte of log data flows each day into the security infrastructure of a private research university in New York. To draw results from that data, the university connected Claude to the system. The institution is Syracuse University, whose Assistant Vice President of Enterprise Data and AI, Andrew Joncas, told Anthropic's case study that the team puts "AI in front of" all the data and is "getting results in minutes."